**Can someone lay out the sampling rules for Claude when called from an OpenAI SDK? I'm writing input validation for our settings panel.**

Three rules cover it in Claude's OpenAI SDK compatibility layer, which lets OpenAI client code reach the Claude API. First, `temperature` runs from 0 to 1 inclusive, and a larger number is capped at 1. Second, `top_p` is handed on to the model. Third, a request carrying both `temperature` and `top_p` returns a 400 error, so let users pick at most one. Then add a model check: Claude 4.7 and later models and Claude Mythos Preview return a 400 error for any `temperature` below 1 and any `top_p` other than `0.99`. For those models, omit both fields.